**Q: Phone invites and CRC device calls in the Zoom Video SDK for Linux: what events report on them?**

The Linux API reference in the partner-built Zoom plugin lists two phone callbacks and one CRC callback in `IZoomVideoSDKDelegate`, the C++ interface for session events. `onInviteByPhoneStatus` takes a `PhoneStatus status` together with a `PhoneFailedReason reason`. `onCalloutJoinSuccess` takes an `IZoomVideoSDKUser* pUser` and the number as `const zchar_t* phoneNumber`. The CRC group consists of `onCallCRCDeviceStatusChanged`, whose only argument is a `ZoomVideoSDKCRCCallStatus status`.

```cpp
// Phone
virtual void onInviteByPhoneStatus(PhoneStatus status, PhoneFailedReason reason) = 0;
virtual void onCalloutJoinSuccess(IZoomVideoSDKUser* pUser, const zchar_t* phoneNumber) = 0;

// CRC
virtual void onCallCRCDeviceStatusChanged(ZoomVideoSDKCRCCallStatus status) = 0;
```